A content strategist at a logistics company is tempted by a catchy phrase that the largest rival invented to describe its service. Customers have begun repeating it, and it would fit neatly in her next headline. The brand-review skill, which belongs to the marketing plugin in Anthropic's knowledge-work-plugins repository, advises against it. Among its guidance on competitor and category terms, it says a brand should identify terms competitors have coined and avoid them, and it gives the reason: "to prevent reinforcing their positioning". Positioning here means the way a competitor frames itself in the market. The same guidance points to what she can use in its place, namely her brand's preferred framing of the product category and its preferred differentiation language.